Every Monday, Tomás, a support team manager, asks Claude to sort last week's complaints by his severity rules. He then copies the result into a second request that drafts a summary for leadership. A calendar reminder keeps him from forgetting.

Skills in a Claude plugin can take over both the reminder and the copying. A plugin is a group of files that teaches Claude a specific job, and its skills hold the knowledge and workflows for that job. A recurring skill can run as a scheduled task, with Tomás's criteria applied each time, so the sorting follows his severity rules on every run. Skills can also chain to each other, with the output of one feeding the next. The sorting skill's result becomes the material for the summary skill. Plugins are available on all paid Claude plans.